An orchard-harvest forecasting company signs its servers' tokens with an OpenID Connect provider that its engineer can't find among the choices in the Claude Console. She wonders whether switching vendors is the price of letting growers pay for their own Claude usage through Linked billing (beta).

No switch is needed. The **Identity provider** field on the app's **Client authentication** tab names the issuer that signs the back end's tokens, with AWS, Google Cloud, and Kubernetes as examples. When a provider isn't among the listed ones, any OpenID Connect provider can be registered as a federation issuer for Workload Identity Federation.

With the Admin role, she clicks **Register a new issuer** on that tab, fills in the details, and clicks **Register**. The company's provider can then be selected as the app's **Identity provider**.